Two departments at a museum each built an extension for Claude Code, and both called a command `review`. A curator who installed the pair asks their author, Lena, how to keep them from clashing.

Conflicts between plugins get four recommendations in the plugin-structure skill, which Anthropic publishes in the plugin-dev plugin of its claude-plugins-official repository. Lena should give components unique, descriptive names; the skill's naming advice favors names like `code-quality-checker.md` over vague ones like `misc.md`. If needed, she can namespace commands with the plugin name, meaning the command's name includes the plugin it belongs to. Potential conflicts should be documented in the plugin's README. She can also consider command prefixes for related functionality.

A command's name follows its file name, as `code-review.md` gives `/code-review`, so renaming the file in `commands/` is how she applies a clearer name.